**Q: Looking for a standalone system card on Claude Fable 5, but everything I turn up has Mythos in the title too. Am I missing it?**

You have found the right document. Claude Fable and Claude Mythos models with the same version number are documented together in one system card, so the Claude Fable 5 material is in the Claude Fable 5 and Mythos 5 System Card. The pairing holds for three versions:

- Fable 5 with Mythos 5: https://www.anthropic.com/claude-fable-5-mythos-5-system-card
- Fable 5.1 with Mythos 5.1: https://www.anthropic.com/claude-fable-5-1-mythos-5-1-system-card
- Fable 5.2 with Mythos 5.2: https://www.anthropic.com/document/claude-fable-5-2-mythos-5-2-system-card

Of these three, only the 5.2 address has `/document/` in its path.